**Q: Why so much fuss over marking a feature "not available" in a Claude API latency search? The eval catches our mistakes anyway, doesn't it?**

It catches all but this one. A lever (a possible latency change) that you include gets measured, so a wrong guess about it shows up in the results. A lever that you skip never runs, which makes the skip the one decision the eval has no chance to correct.

For that reason, a measured search confirms "not available" on the lever's own documentation page, freshly fetched. A cached platform availability table is never enough evidence alone. Once confirmed, the lever is listed in the plan as out, on its own line, with the reason next to it.